**Q: We've run on backlogs and story points for years and it mostly feels fine. What does Anthropic's AI-native SDLC playbook think is wrong with planning that way?**

A: Its complaint is distance from the original idea. The playbook argues that in traditional planning an idea has to pass through backlog entries, user stories, story points and refinement meetings before anyone can act on it. Ownership transfers at every handoff, so the version that reaches engineering is several steps removed from what the originator meant. The alternative it proposes has the originator brainstorm with Claude and write the result down as intent.md, a proto-spec in the originator's own terms.